The same automatic sign-up request from Amara's MCP (Model Context Protocol) client succeeds against one authorization server and is refused by another. Both requests list an identical `localhost` callback address, and the server that refuses supports OpenID Connect (OIDC).

That difference is a likely cause. Amara is using Dynamic Client Registration, which obtains OAuth client IDs without user interaction. Authorization servers that support both OIDC and Dynamic Client Registration may enforce additional constraints on redirect URIs, based on the `application_type` parameter defined in OpenID Connect Dynamic Client Registration 1.0. Non-OIDC servers safely ignore that parameter.

Amara checks that her `application_type` suits her redirect URIs. A locally-hosted application reached via `localhost` SHOULD use `application_type: "native"`. Dynamic Client Registration is deprecated as of MCP protocol version `2026-07-28`, and new implementations should use Client ID Metadata Documents, meaning HTTPS URLs as client IDs.